**Q: I edited our repo's instruction file on my pull request branch, hoping PR Steward would follow the new version on that same PR. Will it?**

Instruction files aren't read from your pull request's branch. PR Steward, the agent that works on a team's open GitHub pull requests, reads instruction files from the repository's default branch when it runs in an Anthropic-hosted environment. An edit that exists only on your pull request's branch is therefore not the version that PR Steward reads as its instructions. If you want PR Steward sessions to pick up the changed instructions, the change has to be on the default branch, for example after the pull request with your edit has been reviewed and merged into it.